**Q: Huh, my Claude Managed Agent started searching the web and I never added a search tool. Is that intended, and how much of it can I configure?**

It's intended. In Managed Agents, web search is part of the agent toolset and is on by default once you add that toolset, unlike the Messages API, where you add a `web_search` tool to `tools` yourself.

Configuration goes on the toolset's `web_search` entry, which accepts domain lists and `user_location`. Three settings are not available for web search in Managed Agents: `max_uses`, `citations` and `cache_control`. So you can control the domains and supply a location, but you can't cap the number of searches with `max_uses`.